Priya, a budget analyst for a regional bus operator, keeps a spreadsheet in Box that is full of formulas, plus a slide deck with ridership charts. She worries that handing these files to an AI assistant will flatten them into plain text and break the calculations.

According to its Claude marketplace listing, the Box connector lets Claude work with supported Word, Excel, PowerPoint and PDF files while preserving details such as formulas, charts and page layout. For supported files, that addresses her Excel formulas and her PowerPoint charts, and the same goes for the layout of a Word report or a PDF. One condition affects her setup: binary file uploads and downloads require an administrator to enable the relevant Box MCP Server tools.